**What's a Claude Science plugin, and can I add one myself or does someone else have to?**

A Claude Science plugin bundles skills, connectors, and commands so that they're added to Claude together as one unit.

Who sets it up depends on your plan. On a Pro, Max, or Ultra plan, you decide for yourself which sets of Claude Science plugins to add. On a Team or Enterprise plan, an Owner is the one who turns on Claude Science, so a member who wants it needs an Owner to enable it.